**Comparison: four settings of a Bedrock agent when no value is given**

Several attributes of the Anthropic Terraform provider's `anthropic_beta_bedrock_agent` resource, which defines a Managed Agents agent on Amazon Bedrock, resolve differently when they have no value.

| Attribute | Can it be set? | Result with no value |
|---|---|---|
| `model.effort` | Optional | The model's default level, if the model has one |
| `model.inference_geo` | Read-only | Requests use the workspace's `default_inference_geo` |
| `model.speed` | Read-only | `standard` |
| `multiagent.coordinator.agents.agent.version` | Optional | The version that was latest when the agent was added |

The two read-only attributes have plain fallbacks. `inference_geo` is the geographic region for model inference, and the workspace setting takes over when it is unset. `speed` is the inference speed mode. Its other value, "fast", means significantly faster output token generation at premium pricing. Not every model supports `fast`, and invalid combinations are rejected at create time.

The two optional attributes can hold on to an earlier value. `effort` sets how hard Claude works on each inference call, through one of the fieldless nested attributes `low`, `medium`, `high`, `xhigh` or `max`. When an agent update leaves out `effort` and sends the stored model ID, the stored level remains, provided the model still accepts it.

`version` selects which version of another agent a coordinator uses, and it must be at least 1 if specified. Deleting it from the configuration keeps the current version. An omitted `version` moves to the latest when the entry's `id` changes or when the entry's position in a list changes. A coordinator that should follow new versions needs `version` set to the referenced agent's `version`.